**Storage destinations**, on the Claude Console's Data retention page (platform.claude.com/data-controls/retention), is where a company connects its bucket when preparing to offer Enterprise Frontier Safeguards (EFS) to customers on Claude Platform. The admin first selects **Organization** at the top of the page, then follows **Connect storage** together with the company's cloud team. A company that uses a customer-managed key also creates and registers that key as part of this step.